**Finding authorization mechanisms beyond core MCP**

A developer who needs an authorization mechanism that the core Model Context Protocol does not define can check https://github.com/modelcontextprotocol/ext-auth, where the supported add-ons are listed. As of the 2026-07-28 specification, these add-ons can be adopted by choice, leave core behavior intact, can be combined with each other, and may be versioned independently. They are known as MCP authorization extensions, and that GitHub location is the MCP Authorization Extensions repository.